**Viewing and adding the workspaces of a federation rule**

When a program needs to attach a workspace to a federation rule, or check which workspaces the rule has, it targets `/v1/organizations/federation_rules/{federation_rule_id}/workspaces`. Attaching is a POST that gives back a `BetaFederationRuleWorkspace`; checking is a GET that gives back a `BetaFederationRuleWorkspacesPageCursor`. In the Anthropic TypeScript SDK, these are the beta methods `add` and `list` on `client.beta.organization.federation.rules.workspaces`, each starting from the federation rule ID.

```ts
// client: SDK client; params: request parameters
client.beta.organization.federation.rules.workspaces.add(federationRuleID, { ...params });  // POST
client.beta.organization.federation.rules.workspaces.list(federationRuleID, { ...params }); // GET
```